**What happens if my claude-cookbooks pull request skips parts of the template? And who do I ask if a requirement is unclear?**

It may be closed. The pull request template in anthropics/claude-cookbooks ends with this warning: "Pull requests that do not follow these guidelines or lack sufficient detail may be closed." The reason it gives is that this helps maintain high-quality, useful cookbooks for the community. Either problem can lead to closure: not following the guidelines, or providing too little detail.

When you are unsure about any requirement, the template asks you to open an issue to discuss it, and to do so before submitting a PR rather than after.